# Questions and answers: Claude Desktop's built-in browser

**How do I open it?**
You describe the web task in Claude Desktop, and the browser opens for you beside the conversation. A request such as "Compare delivery times on these three suppliers' sites and put them in a table" is enough, and the completed table arrives in the conversation.

**Why does Claude use my Chrome instead?**
If you already use Claude in Chrome, the extension that lets Claude work in your own Chrome browser, it remains your default. The built-in browser is the default only for people who don't already use the extension.

**Can I change that default?**
Yes, at any time:

1. Open **Settings > Capabilities** and find **Where Claude works**. If there is no such section, open **Settings > General** and find **Tasks**.
2. Set **Preferred browser** to **Built-in browser** or **Chrome (Claude in Chrome)**.

A message box that shows **Chat** and **Cowork** means you have the legacy layout, which keeps **Preferred browser** in **Settings > Cowork**.

**Are these the only two browsers?**
Not always. A cloud browser, in beta, may also be available to you on a Pro, Max or Ultra plan.

**How do I sign out of the sites I used there?**
Select **Clear browsing data** in the browser panel's **⋮** menu. You'll need to sign in to your sites again afterward.

**Does clearing data affect anything else?**
It can. The browser in Claude Code may be signed out too.